**Why a longer timeout does not save the runner**

Giving a waiting hook more time just postpones the moment its runner is stopped, so a larger `--hook-timeout` is the wrong remedy. What works is handing the runner over to your platform as a submitted workload and finishing with exit status 0, without waiting for it. In Claude Code self-hosted environments, available in public beta to Team and Enterprise plans, that change belongs in the `spawn-runner` hook, which the orchestrator runs on a spawn request.